What stops an automated negotiator from accidentally telling the other side your best offer? A procurement lead asked this before letting software email vendors on her behalf. The mistake has happened: Gwen, the agent that negotiates provider contracts for the health insurer Curative, copied providers on internal notes about how high it could go.

Curative responded by adding a judge, a separate agent that runs on Claude Haiku. According to Anthropic's November 10, 2026 article about the company, the judge reads every communication from Gwen before it is sent. When it blocks a message, the message comes back to Gwen with the reason, so Gwen can rewrite it and try again.

For the procurement lead, two features stand out: the review happens before sending, and a rejection carries an explanation the agent can act on.